A last-modified time is not currently available for project documents listed by the Claude Compliance API endpoint List project attachments: the `updated_at` field exists, but it is reserved for future use and always null for now. Each document does come with an `id` like `claude_proj_doc_abcd`, a `created_at` value, a `filename` like `document.txt`, and a `mime_type` fixed at `text/plain`. Its `type` is `"project_doc"`, and the object is named `ProjectDoc`.